**Our app relies on its own function definitions, typed output and an MCP server. We're planning a move to Claude Models on Google Cloud (Anthropic managed). Will those pieces be there?**

Yes, with some of them in beta. On this offering, where Anthropic runs the Claude API behind your Google Cloud project, custom tools are supported, async tools included. So are forced tool use, parallel tool use and programmatic tool calling. For typed output, structured outputs are available, covering strict tool use and the typed structured output helpers. Agent Skills work in both forms: custom Skills and pre-built Agent Skills.

The beta pieces are the tool runner and the MCP connector, along with its client-side MCP helpers. Your MCP integration is therefore the part to plan around a beta feature. Confirm model support under **Availability** on each feature's page.